Hannah runs operations for a game studio and wants a dashboard showing how her teams have grouped their Zoom whiteboards, with a detail view when someone clicks on a group. The dashboard only displays information and changes nothing.

Those groups are whiteboard projects, and two of Zoom's classic OAuth scopes, the named permissions an app requests, are for viewing them. The reference in the partner-built Zoom plugin for Claude describes `whiteboard_project:read` as viewing the user's project information and `whiteboard_project:read:admin` as viewing the account's project information. Both cover the same two APIs, List all projects and Get a project.

Her overview screen would call List all projects and the detail view would call Get a project. Because she wants the whole studio's picture rather than one person's, `whiteboard_project:read:admin` is the match.